**Someone here configured a proxy to add `cache_control` to our model traffic ages ago, and it never caused trouble on self-hosted Claude Managed Agents 0.16.0. Why is it on the upgrade risk list?**

Working on 0.16.0 doesn't mean that it will work afterward. When you upgrade from 0.16.0 or earlier, model calls from the new release can fail if a proxy between your server and your inference provider adds `cache_control` to them. The fix is in the proxy: turn off the behavior that adds the field.

Setup work of this kind is normally done while the old release is still running, so schedule the proxy change before the upgrade. If the proxy also filters Claude API requests, have it allow the `anthropic-beta` header and the `thinking.block_binding` field.